**Why a member's plugin marketplace is hidden in Claude for Government**

If a marketplace that a member added earlier no longer shows, a switch on the Claude for Government **Config** page may be off; the hiding requires Claude Desktop 2.16120.0 or later. The same off state narrows **Plugin sources** in Claude Code: under **Any source**, members install only from marketplaces that the **Approved plugin sources** list allows. Turning the switch on lets members add marketplaces and install plugins from them, in Claude Code and in Claude Desktop from version 1.37937.0. Its name is **Let members add plugin marketplaces**, and off is its default.